The Create Bundle Credential endpoint of Claude Tag, `POST /v1/organizations/claude_tag/bundles/{bundle_id}/credentials`, is a beta call that adds a secret for an outside service to a Bundle. An example curl request to it sends four headers: the content type, the API version, the beta name and the API key as a bearer token.

```bash
-H 'Content-Type: application/json' \
-H 'anthropic-version: 2026-10-21' \
-H 'anthropic-beta: experimental-claude-tag-2026-10-21' \
-H "Authorization: Bearer $ANTHROPIC_API_KEY"
```